**Q: I'm new to Claude plugins. The Pyvar Portfolio Analytics page shows "Verified" next to the developer tier. What does that label mean?**

The label concerns who made the plugin. In the Claude marketplace, Pyvar Portfolio Analytics has the developer tier "Verified", and the marketplace defines the tier this way: "Verified plugins come from developers whose identity Anthropic has verified." Anthropic is therefore the party that did the checking, and what it checked was the developer's identity. The plugin that carries this label offers 50 portfolio-analytics functions and is listed under the Finance and Finances categories.